**Why a workflow run needs its own logger**

Reusing the `agent_visualizer` helpers from the Claude Cookbook for a Claude Code dynamic workflow leaves out the workflow's own events, because those helpers were not written to cover them. A small hand-written loop over the Python Agent SDK stream (version 0.2.90 or later) fills the gap. It should add branches for the two message classes that workflows emit as their agents run in the background: `TaskProgressMessage` and `TaskNotificationMessage`.

```python
if isinstance(msg, TaskNotificationMessage):
    print(f"[{msg.status.capitalize()}] {msg.summary}")
elif isinstance(msg, TaskProgressMessage):
    print(msg.usage.get("total_tokens", 0), "tokens")
```